**Q: My Claude Code sandbox allows a whole range of domains through a wildcard, but I want one of them shut out. Can I make an exception without rewriting the wildcard?**

Yes. Claude Code 2.1.113 added a setting for this, `sandbox.network.deniedDomains`. It blocks specific domains even when a broader wildcard in `allowedDomains` would otherwise permit them. In practice, you leave the wide `allowedDomains` entry as it is and name the unwanted domain under `sandbox.network.deniedDomains`. Where a domain is covered by the wildcard and also named as denied, it is blocked. The setting first appeared in 2.1.113, so you need that version or a later one.